# Handover note to the incoming IAM administrator

You are inheriting the permissions for the `/v1/compliance` routes on Claude Platform on AWS, and requests arrive in two kinds.

Some colleagues will ask for the audit log. They mean the Activity Feed of the Compliance API, which covers the whole organization and contains access transparency events. Grant `aws-external-anthropic:ListComplianceActivities` with `Resource: "*"`, which opens `GET /v1/compliance/activities`. If someone with that grant reports an error, check whether the Compliance API has been set up for the organization, because the route returns an error until it has.

Others will ask to review flagged messages. That is the Safety Cases API, which exposes messages that automated safety monitoring flagged. I ask each requester three questions.

*Do you need to see cases and notices?* `RevealAccountComplianceReviewCases` covers both `GET /v1/compliance/review/cases` and `GET /v1/compliance/review/cases/{id}`. Notices are separate: `GET /v1/compliance/review/notices` needs `RevealAccountComplianceReviewNotices`.

*Do you need the message text?* Prompts and responses are readable only with `RevealAccountComplianceReviewItem`, through `GET /v1/compliance/review/items/{id}`.

*Should you be able to close a case?* Responding closes it, so treat `RespondToAccountComplianceReviewCase` (`POST /v1/compliance/review/cases/{id}/respond`) as the power to close cases.

Whatever the answers, remember that the four Safety Cases actions are account-scoped and take `Resource: "*"`. You cannot confine a reviewer or a responder to one workspace or one region. Approve a request only when the person can be trusted with all of the organization's Safety Cases and flagged messages.